The Archive Tunnel Certificate endpoint of the Claude Admin API (beta, and deprecated in favor of `/v1/tunnels` on the Claude API) permits archiving the last non-archived certificate of an MCP tunnel. Archiving removes a certificate from the set that Anthropic trusts for the tunnel, so this call leaves the tunnel with no non-archived certificate. The consequence is an interruption: the tunnel rejects MCP traffic until a new certificate is added.